The service account behind a pet-adoption chatbot sends messages all day without trouble. When its developer reuses it to fetch the list of open cases about flagged content, every call returns HTTP 403.

Those calls go to the Safety Cases API. On Claude Models on Google Cloud (Anthropic managed), its IAM permissions apply to every workspace in the organization, and `roles/claude.admin` is the only one of the three predefined roles that has them. The account's `roles/claude.user` falls short. The five permissions are:

```
complianceReviewCases.list    GET  /v1/compliance/review/cases
complianceReviewCases.get     GET  /v1/compliance/review/cases/{id}
complianceReviewCases.update  POST /v1/compliance/review/cases/{id}/respond
complianceReviewNotices.list  GET  /v1/compliance/review/notices
complianceReviewItems.get     GET  /v1/compliance/review/items/{id}
```

The calls succeed from an identity granted `roles/claude.admin` on the Google Cloud project. That identity reaches cases from all workspaces, not just the chatbot's, and it can respond to a case, which closes it.